**Terse one: customer's Linked billing token on `/v1/messages`. Extra billing fields? And can it count tokens or list models?**

No extra fields. On `/v1/messages` and `/v1/chat/completions`, the customer's OAuth access token bills that customer by itself, so neither `billing_policy` nor the `anthropic-user-profile-id` header is needed. Yes to the other two: the token is also accepted on `/v1/messages/count_tokens` and the Models endpoints. Those are the only endpoints where it works. Send anything else on the Claude API as your operator service account. All of this belongs to Claude Platform OAuth, which is in beta and can change.